**Did the server store everything the agent wrote?**

Answering that question on a self-hosted Claude Managed Agents server, where the Files API is in preview, takes a look at the session's events. Any output that the server was unable to store is reported there. Send both `managed-agents-2026-04-01` and `self-hosted-files-2026-12-09` as betas on the list request, and filter it to the type that carries these reports, `session.error`.